**Decision guide: should we rewrite our compaction for preserved thinking?**

This guide is for Claude API applications that summarize history themselves and replay some turns, on models with preserved thinking (Claude Fable 5.2, for example). On those models a thinking block stays valid only while the conversation before it is unchanged.

*Measure before deciding.* A rewrite is not automatically required. Run the scheme you have against your evaluation with `drop_block`, the setting that has the API drop thinking blocks that fail the check. The result shows what the current design costs. Record whichever decision follows.

*Keep the experiment out of production.* The field that takes `drop_block` or `error` applies only to the request that carries it, so replayed test requests can be enforced while live traffic stays as it is. Put it in the eval runner's configuration. If it reaches production code before history edits are fixed, all requests carrying it become enforced, and conversations that break today immediately lose reasoning or fail.

*If the cost is acceptable, keep the scheme.* You can either strip thinking from the retained turns, in a deterministic and recorded way, or send `drop_block`. The two lose the same reasoning. Stripping makes the removal explicit, and `drop_block` takes a single field.

*If the cost is too high, change the scheme.* Where your product can use them, server-side compaction or context editing are available choices. Simple compaction is the other: send a summary plus the new turn and leave all older turns out. These two, together with the two ways of keeping the scheme, are the full set of options without the `compact-2026-09-04` beta.

*If you can use that beta,* its on-demand compaction offers an append-only form. Evaluate it the same way and compare it with the `drop_block` figure from your original scheme.